**I think I've hit a bug in Anthropic's Rust crate, and I also have an idea for a feature. Who do I tell, and are ideas welcome or only bugs?**

Both go to the same place. Feedback about the Anthropic SDK for Rust is submitted by filing an issue in the GitHub repository `anthropics/anthropic-sdk-rust`, at https://github.com/anthropics/anthropic-sdk-rust/issues/new. Anthropic invites suggestions, bug reports, feature requests and general thoughts there, so your feature idea is as welcome as the bug. The SDK is in public beta and still under development. Check your version first: the Anthropic-maintained `anthropic` crate starts at 0.1.0, while versions 0.0.9 and below were a community-built SDK that is now archived.